**Q: Can I use made-up product ids in my commerce-builder starter evals, and just leave out the cases my project can't run yet?**

The `/add-commerce-flow` command of the commerce-builder Claude Code plugin (repository anthropics/commerce-agents) says otherwise on both points. Cases use real ids from the user's catalog, and a case that the project cannot support yet gets a skip reason. The command adds a pairing rule: each refusal case has a matching case that the agent must serve. Hostile listings, such as a product description carrying instructions, come from an eval-time overlay or a fake backend, as the plugin's commerce-evals skill describes.